A main agent needs to know which situations call for handing work to a particular sub-agent. In Anthropic's Agent SDK workshop (anthropics/agent-sdk-workshop, Python), you supply that guidance as text written from the viewpoint of the orchestrating main agent rather than the specialist. For a translator sub-agent, such text includes this sentence:

```python
"Use when you need to present content in a different language than the source."
```

The place for this delegation guidance is the `description` field of the sub-agent's `AgentDefinition`.